**Four ways to structure an English language arts lesson**

Kindergarten through grade 2 centers on foundational literacy, while grades 3–5 move to transitional comprehension. Grades 6–8 take up literary and rhetorical analysis, and grades 9–12 call for sophisticated analysis and argument. A lesson's overall structure follows from which of these four groups the grade level falls into, and that choice is made before drafting begins. The grouping is the grade band, which serves as the main structural branch in `references/ela.md`, the ELA pedagogy file of the Claude for Teachers skill `k12-lesson-plan-creation`.